**Error: `fallback_credit_token: was issued on a different platform`**

```text
fallback_credit_token: was issued on a different platform
```

This text comes with a 400 `invalid_request_error` and means that the credit token on the retry originated on another platform. The token belongs to fallback credit, the beta (`fallback-credit-2026-07-01`) that lets a refused Claude request be retried on another model without paying to cache the conversation twice. Either send the retry to the platform that issued the token or leave the token out.